`RawContentBlockDelta` is a union type in the Claude Messages API with five members, and each value is exactly one of these delta types. They are `TextDelta`, `InputJSONDelta`, `CitationsDelta`, `ThinkingDelta` and `SignatureDelta`. The one-line definition in the reference shows three by name and abbreviates the last two:

```
RawContentBlockDelta = TextDelta or InputJSONDelta or CitationsDelta or 2 more
```